**Questions and answers: Anthropic's security program as described in claude-code-playground**

*Which document do these answers come from?*
They come from SECURITY.md, the security policy in the GitHub repository anthropics/claude-code-playground, which is a collection of Claude Code setups, skills and demos from Anthropic DevRel.

*What does Anthropic name as its top priority in that policy?*
It names the security of its systems and of user data. The policy makes this claim at the start of its part on reporting security issues.

*How does the policy regard outside security researchers?*
Anthropic writes that it appreciates their work when they act in good faith. The exact sentence is: "We appreciate the work of security researchers acting in good faith in identifying and reporting potential vulnerabilities."

*Where can a researcher read the rules of Anthropic's bug bounty?*
The policy points to Anthropic's HackerOne program page, https://hackerone.com/anthropic, as the place where the Bug Bounty Program guidelines are kept. SECURITY.md links to that page and does not reproduce the guidelines.

*Who manages the security program, and on what platform?*
The program is Anthropic's, and the policy says that it is managed on HackerOne.

*Should a validated vulnerability be posted as a GitHub issue?*
No. The policy asks that any validated vulnerability be reported through the HackerOne submission form "rather than in a public issue".